**Calling Claude for a second workspace**

*Our C# backend has a client configured with one workspace's `anthropic-workspace-id`. A new reporting feature has to make its Claude API calls for a different workspace. Do I have to construct a whole new `AnthropicClient` by hand?*

No. Derive a copy from the client you already have, using `WithOptions` to give the copy the other workspace's header, and send the reporting requests through that copy:

```csharp
var otherWorkspace = client.WithOptions(options => options with
{
    ExtraHeaders = new Dictionary<string, string> { ["anthropic-workspace-id"] = "wrkspc_other" },
});

var message = await otherWorkspace.Messages.Create(new MessageCreateParams
{
    Model = "claude-opus-5-6",
    MaxTokens = 1024,
    Messages = [new UserMessageParam { Content = "Hello" }],
});
```

The original `client` is unchanged, so the rest of the backend still sends the first workspace's id.